Opening the eval report for a Claude-powered car-maintenance advisor, a developer counts two tabs and wonders whether something failed. Only the unmodified app has been run so far.

Nothing is broken. The report builder used in eval hill-climbing, in its full or lite form, can be run on the flow directory before any improvement round exists. With a single variant on disk, meaning just `baseline/` or no `_state.json` yet, the full viewer shows only two tabs: Evals and Transcripts. The Summary tab auto-hides because there is nothing to compare against, and it stays hidden until a second variant is present. Building the report at this stage is optional and offers a look at the baseline, which is the run of the unmodified app across the full eval set. Once a changed version of the advisor has been run and recorded, there is a second variant for Summary to compare.